# Decision guide: choosing a cloud provider for Claude Code, and what follows for PowerShell

Claude Code has one environment variable for each cloud provider route. Find the service that your organization uses, then set the matching variable.

| You use | Variable |
|---|---|
| Amazon Bedrock | `CLAUDE_CODE_USE_BEDROCK` |
| The Amazon Bedrock Mantle endpoint | `CLAUDE_CODE_USE_MANTLE` |
| Claude Platform on AWS | `CLAUDE_CODE_USE_ANTHROPIC_AWS` |
| Google Cloud's Agent Platform | `CLAUDE_CODE_USE_VERTEX` |
| Claude Models on Google Cloud (Anthropic managed) | `CLAUDE_CODE_USE_ANTHROPIC_GOOGLE_CLOUD` |
| Microsoft Foundry | `CLAUDE_CODE_USE_FOUNDRY` |

Two pairs are easy to confuse. Claude Platform on AWS has its own variable, separate from the Bedrock one. On Google Cloud, the name containing `VERTEX` selects Agent Platform, while the Anthropic-managed offering uses the longer name.

## Does the PowerShell tool need a variable too?

The provider affects one default: whether Claude Code's PowerShell tool is available. `CLAUDE_CODE_USE_POWERSHELL_TOOL` controls it, and the right action depends on the operating system, on Git Bash and on the kind of session.

- **Windows without Git Bash:** do nothing. The tool is enabled automatically.
- **Windows with Git Bash, claude.ai or Console account:** the tool is on by default. Set the variable to `0` if you don't want it.
- **Windows with Git Bash, in an Amazon Bedrock, Google Cloud's Agent Platform or Microsoft Foundry session:** set the variable to `1` to enable the tool.
- **Linux, macOS or WSL:** set the variable to `1`, and make sure that `pwsh` is on your `PATH`, because the tool requires it.

A Windows developer with Git Bash who moves from a Console account to Bedrock therefore has to add the variable to keep the PowerShell tool.